The `patches/` folder inside the report directory (`<report dir>/patches/`) is where the fix job of the Claude Security plugin for Claude Code puts its products. It holds four kinds of file. `F<n>.patch` is the patch for a finding. `F<n>.md` is a note written for each unit, a unit being the entry for one selected finding. `PATCHES.md` is a one-page index, and `patches.jsonl` carries one machine-readable record per unit. All four are rendered by the script `patch_artifacts.py`.